Mei, a scrum master, has just run the command that connects Claude Code to Linear, her team's ticket tracker. Nothing visible changed, and she wonders whether it worked and whether anything is left to do before she asks for a sprint report.

Two steps remain, according to the Claude Code ROI guide in anthropics/claude-code-monitoring-guide. The connection is an MCP server, added through Claude Code's built-in MCP support. The guide's full sequence is:

```bash
# Add Linear MCP server to Claude Code
claude mcp add linear -s user -- npx -y mcp-remote https://mcp.linear.app/sse

# Verify it's working
claude mcp list

# Restart Claude Code to activate the integration
```

Mei first runs `claude mcp list`, which the guide uses to verify that the Linear server is working. She then restarts Claude Code, because the guide says the restart is what activates the integration.